**Q: I've got my Zoom client ID and secret in my `.env`. That should be all a Team Chat chatbot needs, right?**

No, a bot needs three more credentials. For the Chatbot API, which works at bot level, the Zoom plugin's Team Chat setup guide (anthropics/knowledge-work-plugins repository) gives this `.env` file:

```bash
# .env file
ZOOM_CLIENT_ID=your_client_id_here
ZOOM_CLIENT_SECRET=your_client_secret_here
ZOOM_BOT_JID=v1abc123xyz@xmpp.zoom.us
ZOOM_VERIFICATION_TOKEN=your_webhook_secret_token
ZOOM_ACCOUNT_ID=your_account_id

PORT=4000
```

`ZOOM_BOT_JID` takes the Bot JID listed under Features → Chatbot → Bot Credentials. `ZOOM_VERIFICATION_TOKEN` holds the webhook secret token, which is used to verify webhook signatures and is found under Features → Team Chat Subscriptions. `ZOOM_ACCOUNT_ID` comes from App Credentials → Development, the same place as your client ID and secret. The file ends with `PORT=4000`.